**Five mistaken beliefs about checking an MCP tunnel in Claude Enterprise**

During a compromise response, an engineer lists the certificate authorities (CAs) that belong on a Claude Enterprise MCP tunnel, and an Owner compares that list with the tunnel's page. These beliefs lead the check astray.

**"A revoked CA keeps working for a while."** It stops at once. Every install still using it sees requests fail immediately, until an Owner adds the CA again or it is replaced. Re-adding is ruled out whenever the CA's key could be exposed.

**"One fingerprint run covers all installs."** Each install is targeted separately. On Helm, that means the install's own name and cluster context. On Docker Compose, it means the install's own deployment directory.

**"After a rollback, the new CA is irrelevant."** If you went back to the old CA, a proxy might still serve a certificate that the new CA issued, and that proxy could be on an added host. In that situation, the new CA's fingerprint goes on the list.

**"Handle every finding in parallel."** The Owner follows only the first case that applies. An unknown certificate or token comes first and leads to the compromise response. Finding that your own CA was revoked is the second case, and it is followed only when nothing is unknown.

**"The check is the end of the response."** The check is run because a step called for it, and the response picks up again at that step. A tunnel that has already failed is not checked again.